`description` is an optional string field of `Tool`, the Model Context Protocol (MCP) 2026-07-28 interface that defines a client-callable tool. It holds a human-readable account of the tool, for example "Get current weather data for a location" on a tool named `get_weather_data`. Clients can use this text to improve the LLM's understanding of the available tools, so it works like a "hint" to the model. A tool definition remains valid without it.